# Questions about stored credentials in the MCP Inspector CLI

These answers cover `mcp-inspector --cli`, the scripting client for testing Model Context Protocol servers.

**Can the CLI use the sign-in I did in the web Inspector?**
Yes, on the same machine. `--use-stored-auth` picks up that token, and it refreshes the token first when a refresh token is stored. It needs `--server-url` because tokens are looked up by URL.

**Why was `--use-stored-auth --dpop` refused?**
`--dpop` sender-constrains tokens with DPoP (RFC 9449) for the run, but `--use-stored-auth` injects a plain bearer token. Use `--stored-auth-only --dpop` to send a stored token with proofs. An ad-hoc `--server-url` gets DPoP only through `--dpop`, whereas `oauth.dpop` in a catalog entry takes effect on its own.

**How do I discard a stored sign-in?**
`--relogin` removes the server's stored OAuth state before the connection. If the authorization server advertises a revocation endpoint, the grant is revoked there too, and `--no-revoke` skips that part.

**How do I watch a sign-in step by step?**
Pass `--oauth-debug`. It logs `[oauth]` lines to stderr, one per request and response, for protected-resource and authorization-server metadata, client registration, the authorization URL and the token request and response, so the broken step is printed last. It redacts tokens, codes, PKCE verifiers and client secrets. A still-valid stored token triggers no OAuth requests, so pair the flag with `--relogin`.

**Can I see my saved servers without connecting?**

```bash
mcp-inspector --cli --catalog ~/.mcp-inspector/mcp.json --method servers/list
mcp-inspector --cli --catalog ~/.mcp-inspector/mcp.json --method servers/show --server my-server
```

`servers/show` hides `env` values, sensitive headers and OAuth client secrets. It leaves credentials in a server `url` (userinfo or query tokens) and in stdio `args` unscrubbed, so check raw URL and `detail` fields before pasting them into an issue.